A Claude Code mod (plugin code that can draw interface elements) may need a list row that is a single pressable with a chip or dim detail inside it. Version 2.1.295 allowed this by letting `Button` take strings and `Text` as children. A mod may also need to alert the user with a native notification that follows the user's own notification setting, and to learn which channel sent it. For that, the release added `$.ui.notify`.